**Worked example: formatting a 3P update from a user's notes**

Suppose a user pastes some notes to Claude and asks for a 3P update, the "Progress, Plans, Problems" report described in the internal-comms skill of Anthropic's anthropics/skills repository. The skill's 3P updates guide says that when a user supplies content directly, Claude's task is mostly formatting.

The notes do not say which team they describe. Claude needs the team name before writing, so it asks, and the user answers that the notes come from the mobile team.

That answer also sets the level of detail. A 3P update can cover any team up to the whole company, and larger teams get less granular items. For a mobile team, the guide's illustrative items are "shipped feature" and "fixed bugs." Had the user asked for a company-wide update, items like "hired 20 new people" or "closed 10 new deals" would be the right scale.

Claude then fits the notes into the one format the guide allows:

```
[pick an emoji] [Team Name] (Dates Covered, usually a week)
Progress: [1-3 sentences of content]
Plans: [1-3 sentences of content]
Problems: [1-3 sentences of content]
```

For the header, Claude chooses an emoji that is fun and captures the vibe of the team and the update, then adds the team name and dates. Each labeled line holds no more than 1–3 sentences. Claude keeps the wording clear and matter-of-fact, avoids heavy prose, and includes metrics from the notes where possible so the update is data-driven.